At an architecture firm, the person who administers Claude suspects that staff are running routine emails and summaries on the priciest option simply because it's what opens first. Model defaults and entitlements in Claude Enterprise, part of Anthropic's July 2, 2026 announcement, address this in two ways.

A model default sets which Claude model new conversations start with, and admins can set it across chat, Cowork and Claude Code. The aim is that routine work doesn't necessarily default to the most expensive option. Entitlements govern availability: admins control which models are available to specific roles or across the entire organization. The firm's admin can therefore choose a starting model for new conversations and, separately, decide which models a given role may use at all.